The settings for a beekeeping-supply shop's Claude agent live on a wiki page that someone is supposed to refresh after each change. The owner's developer would rather have the configuration sit next to the code and change through pull requests.

The `ant apply` CLI command fits, and it requires CLI version 1.30.0 or later. It manages Claude API agents, environments, skills, memory stores, deployments and vaults as files in a repository, where they go through the same review as code. Vault files need version 1.34.0 or later.

The developer describes the agent in a file, applies it and approves the plan:

```bash
ant apply agents/shop-helper.md
```

The first run creates the agent. After an edit to the file, the same command shows an update rather than a create, provided the generated `claude-lock.json` has been committed so that the run can find the existing resource.